**Enabling async tools in Python for Claude Managed Agents**

*Python SDK, Managed Agents. How do I let the agent keep going while tool calls run?*

Pass `async_tools={"type": "enabled"}` when you create the session. The call is in the Python SDK's beta namespace:

```python
session = client.beta.sessions.create(
    agent=AGENT_ID,
    environment_id=ENVIRONMENT_ID,
    async_tools={"type": "enabled"},
)
```

`AGENT_ID` and `ENVIRONMENT_ID` stand for your own agent and environment. The value is an object with a `type` key. With this setting, the agent can continue working and reply to your messages while its calls are open. The field has to be part of the create request, the agent's model must support async tools, and you need the latest SDK version, since older ones lack the field.